**Spotting booked hours that are probably just the standard**

Real shop time is untidy, so hours that line up almost perfectly suggest an ERP posted the standard. Two patterns count as evidence. Dividing actual run hours by quantity may land within 1% of the run standard on the routing, or at least two work orders sharing a part and operation may show run hours per unit within about 1% of each other. Either one earns the row `actuals_confidence: probable_standard`. The test, applied by code to all actuals rows, is the backflush check of the Claude for Manufacturing skill `data-consolidate`.